**Q: Coming from APIs where every request carries the model and prompt. In Claude Managed Agents, what order do the calls go in, and how do I edit things later?**

The agent comes first. In Claude Managed Agents (beta), an agent is a persisted, versioned config holding `model`, `system`, `tools`, `mcp_servers` and `skills`, and every session references an existing one.

```
POST /v1/agents        # once; store agent.id and agent.version
POST /v1/sessions      # every run; agent: "agent_abc123"
POST /v1/agents/{id}   # change the agent's behavior
```

An update that changes the agent produces a new version. Running sessions keep their pinned version, and new sessions get the latest unless you pin with `{type: "agent", id, version}`. Re-creating the agent on each run leaves orphaned agents behind. If `ant apply` manages the agent, edit its file and re-run that command instead of calling the update endpoint.